**New wording for work that runs on a schedule in the cloud**

Aisha writes the internal handbook for her agency's developers. Her chapter on recurring jobs in Claude Code says to look for the word "routine", and a new hire reports that the prompts never show it. She wonders whether the feature was removed.

What she is seeing is a change of label. Claude Code 2.1.332 (November 25, 2026) changed `/schedule`, permission prompts and the cloud offer in `/loop` to say "cloud scheduled task" instead of "routine" or "cloud schedule". The `/routines` command still works.

Aisha updates the chapter to use "cloud scheduled task" wherever it quotes those three places, so that readers recognize what is on screen. The step that tells people to type `/routines` can stay as written.